**Orchestration tools in the Claude Agent SDK**

Five built-in tools make up the orchestration category of the Claude Agent SDK:

- `Agent` spawns subagents.
- `Skill` invokes skills.
- `AskUserQuestion` asks the user.
- `TaskCreate` and `TaskUpdate` track tasks.

The last two carry an exception. Some models don't get the task-tracking tools, and on those models Claude Code provides `TaskCreate` and `TaskUpdate` only when you opt in.